Mixing `code` and `cli` in one `gateway.yaml` stops the Claude apps gateway at boot. Both keys hold a managed policy's Claude Code settings, `code` being recommended and `cli` legacy. The rule also counts `settings`, the earlier spelling of `cli`, so a file with both `code` and `settings` fails as well. Because the check covers the whole file, move every policy block under one key in a single edit rather than converting policies one at a time.